Priya, a data analyst, ran the Claude Code installer on her work laptop and watched it finish without complaint. When she typed `claude` in Windows CMD, she got `'claude' is not recognized as an internal or external command`.

This symptom means the shell can't find the installed program, and its wording depends on the platform:

| Platform | Message |
| :- | :- |
| macOS | `zsh: command not found: claude` |
| Linux | `bash: claude: command not found` |
| Windows CMD | `'claude' is not recognized as an internal or external command` |
| PowerShell | `claude : The term 'claude' is not recognized as the name of a cmdlet` |

The usual remedy is to verify and correct the PATH, the list of folders a shell searches for commands. Windows has one exception: if the message first appeared right after Claude Code updated, restore `claude.exe` from its backup instead. Priya's install is brand new, so she checks her PATH.